During a team meeting, a marketing manager proposes dropping the fact-check step for AI-drafted reports. His reasoning is that the newer assistants hardly make things up anymore.

He is partly right. Anthropic has seen improvements on hallucinations, the errors in which an AI model invents information, with each new version of Claude. But Claude still sometimes hallucinates, and Anthropic describes the issue as an ongoing challenge for the entire AI field, not at all a solved problem. Rarer errors are also easier to miss, since people often stop checking and a wrong answer can look just like a right one. The team should keep its review step for Claude's drafts. That means double-checking specific numbers, dates and citations, and cross-referencing critical claims with trusted sources before a report goes out.